**What makes a Managed Agents thread terminate? I'm new, and the word sounds like a crash.**

A crash-like failure is only one possibility. In a Claude Managed Agents (beta) multiagent session, each agent works in its own thread, and the session stream sends `session.thread_status_terminated` in cases such as these:

1. The thread was archived.
2. The thread hit an unrecoverable error.
3. The thread was an advisor consultation thread, and the consultation ended. An advisor is a model that the primary thread can consult mid-turn for strategic guidance.

These are examples, not a complete list. The event identifies the thread through `session_thread_id` and `agent_name`, so you can compare the id with threads you archived yourself via `POST /v1/sessions/{sid}/threads/{tid}/archive`.